The condition `if: always()` keeps the lockfile step of a GitHub Actions job running after a failed `ant apply`. This matters because the `ant` CLI records each Claude API resource it created in `claude-lock.json` even when the apply stops partway, and that record must be committed. Pushing the commit requires the `contents: write` permission.

```yaml
permissions:
  contents: write
steps:
  - name: Apply
    run: ant apply --yes .
  - name: Commit the lockfile
    if: always()
```